# How to Build the Canvas in a Concept-Map Playground

The playground skill in Anthropic's Playground plugin (GitHub repository anthropics/claude-plugins-official) produces single-file HTML explorers called playgrounds. Its concept-map template tells Claude to render a map of nodes (concepts) and edges (relationships) with a `<canvas>` element and manual draw calls. These steps follow the template's key patterns.

1. **Detect which node is under the mouse.** Hit testing compares the mouse position with each node's bounding circle, on mousedown and on mousemove.
2. **Support dragging.** When mousedown lands on a node, track the offset, then update the node's position on mousemove.
3. **Let the user draw edges.** The user clicks node A and then clicks node B, and an arrow is drawn between them with the selected relationship type.
4. **Show tooltips.** On hover, position a div absolutely over the canvas and fill it with description text.
5. **Add force-directed auto-layout.** A simple spring simulation does the work: every pair of nodes repels, edges pull their nodes together, and the simulation iterates 100-200 times with damping.
6. **Paint in the right order.** Clear the canvas, draw the edges, and draw the nodes last.

The template gives this function for the painting step:

```javascript
function draw() {
  ctx.clearRect(0, 0, W, H);
  edges.forEach(e => drawEdge(e));  // edges first, under nodes
  nodes.forEach(n => drawNode(n));  // nodes on top
}
```

Because `drawEdge` runs over every edge before `drawNode` runs over any node, the edges end up underneath and the nodes appear on top.